**`[runner:session] repo-committed` in self-hosted runner alerts**

`[runner:session] repo-committed` is the text that alerts should look for when Claude Code's self-hosted runner refuses a repository setting. Claude Code 2.1.354 (December 21, 2026) rewrote the error for a refused repository setting so that it named the file and the entry involved. Since the wording changed, any alert that matched the old text needs updating.

```
[runner:session] repo-committed
```